Scaling a Deployment down is only half of stopping the servers for a database swap in self-hosted Claude Managed Agents on Kubernetes, because you also wait for the pods to go away. With the dispatcher and sandbox pods already stopped and the server Deployment's name stored in `$server`, set its replicas to zero:

```bash
kubectl -n cma-server scale deployment/$server --replicas=0
```

Then allow up to 90 seconds for deletion of the pods labeled `anthropic.com/role=server`:

```bash
kubectl -n cma-server wait --for=delete pod -l anthropic.com/role=server --timeout=90s
```